**Meeting a FedRAMP requirement when using Claude**

When a customer is required to comply with FedRAMP, a certification for cloud services, Anthropic says the customer must take one of two paths to Claude. The first is to access Claude models through a cloud service provider that holds FedRAMP authorization, which means Amazon Bedrock in AWS GovCloud or Google Cloud Vertex AI with Assured Workloads. The second is to use Anthropic's government application, Claude for Government.